When the QuickBooks employee list shows staff but the payroll readiness check reports not ready, no payroll run may be staged by a skill in Anthropic's Small Business plugin. The skill still reads both calls and builds the roster from the employee list, because rows came back from it. A single line to the owner states the two answers, putting the conflict on record, and the issue is raised with the connector instead of being bypassed. These instructions form Trap 7 of the plugin's QuickBooks report traps file.